A backend engineer named Hana is done talking about a gap in the Model Context Protocol (MCP). She wants to write the specification change and the code that proves it works, and she is looking for the kind of group where that happens.

An MCP working group fits, because its purpose is to build a concrete solution. Its output takes one of three forms: Specification Enhancement Proposals (SEPs), reference implementations, or stewardship of an endorsed project such as the Inspector, the Registry or an SDK. The people who run a working group are called Leads. It lasts until its deliverables are complete. Transports is one example. Hana should find the working group whose scope covers her gap, join its Discord channel and call, and take on deliverables when she is ready.